After changing a cache lifetime setting in Claude Code, Mei has been "verifying" it with a stopwatch: she waits ten minutes, sends a message, and guesses from the response speed whether the change took hold.

A direct check exists. The prompt cache has two possible lifetimes, or TTLs (time to live), and Claude Code reports which one the main conversation's cache writes used. She runs a non-interactive request with JSON output:

```bash
claude -p "hello" --output-format json
```

In the result she reads `usage.cache_creation`. One-hour cache writes are counted under `ephemeral_1h_input_tokens`, and five-minute cache writes under `ephemeral_5m_input_tokens`. A `-p` run belongs to the main conversation bucket, which is why it serves as the test. If Mei asked for an hour and the tokens appear under the five-minute field, she should look for an ignored value or a higher-priority control such as `FORCE_PROMPT_CACHING_5M=1`.